**Emergency Data and External Contacts in the Zoom Phone API**

The partner-built Zoom plugin in the GitHub repository anthropics/knowledge-work-plugins includes an endpoint inventory for Zoom Phone at `skills/rest-api/references/phone.md`. The inventory groups operations by tag, and it gives each operation an HTTP method, a path and an operation ID, the name that identifies the operation. All paths are relative to the base URL `https://api.zoom.us/v2`.

The Emergency Addresses tag has five operations. On the collection path `/phone/emergency_addresses`, GET lists the addresses (`listEmergencyAddresses`) and POST adds one (`addEmergencyAddress`). On the item path `/phone/emergency_addresses/{emergencyAddressId}`, GET returns the details of an address (`getEmergencyAddress`), PATCH updates it (`updateEmergencyAddress`) and DELETE deletes it (`deleteEmergencyAddress`).

Emergency service locations form a separate tag, and their path does not contain the word "emergency". They are managed under `/phone/locations`, where GET lists them (`listLocations`) and POST adds one (`addLocation`). A single location is addressed as `/phone/locations/{locationId}`, which accepts GET (`getLocation`), PATCH (`updateLocation`) and DELETE (`deleteLocation`). A sixth operation adds locations in a batch: POST `/phone/batch_locations`, with operation ID `batchAddLocations`. That batch path stands apart from `/phone/locations` and is not nested under it.

External Contacts repeats the five-operation shape of Emergency Addresses. GET and POST on `/phone/external_contacts` list contacts and add one (`listExternalContacts`, `addExternalContact`). GET, PATCH and DELETE on `/phone/external_contacts/{externalContactId}` read, update and delete a single contact (`getAExternalContact`, `updateExternalContact`, `deleteAExternalContact`).